A stress scenario shows the effect of a hypothetical shock that a third-party platform ran against the holdings it analysed; it does not predict the portfolio's future. Claude is directed to make the hypothetical nature clear every place it reports a scenario result, and it must not describe any of them as the outcome the portfolio will see. The "Reading platform analytics" rules in Anthropic's Claude for Financial Advisors plugin are where this requirement is written.